The Salesforce in Claude plugin, announced in beta on September 15, 2026, has 37 skills. According to Anthropic's changelog entry, these skills cover a seller's daily work in five named areas: account research, call prep, deal reviews, pipeline dashboards, and CRM updates. The plugin was built with Salesforce and works with the seller's accounts, opportunities, and pipeline.